The user profile header, `anthropic-user-profile-id`, connects a request to one end customer under Enterprise Frontier Safeguards (EFS, in beta) on Claude Models on Google Cloud (Google managed). Python SDK users pass `user_profile_id` on an `AnthropicVertex` client, and the SDK sets the header from it:

```python
message = client.messages.create(
    model="claude-fable-5-2",
    max_tokens=256,
    messages=[{"role": "user", "content": "Hello"}],
    user_profile_id=profile_id,
)
```

Platforms that forward headers received from end customers must overwrite this particular header.